On a pet adoption site built with Ruby, the staging server has a blank `ANTHROPIC_API_KEY` and a real `ANTHROPIC_AUTH_TOKEN`. Earlier versions of the Anthropic Ruby SDK let the blank key hide the token and everything after it, so the team added code that deleted the empty variable at boot.

The SDK release for API version `2026-10-21` makes that code unnecessary, because an empty `ANTHROPIC_API_KEY` or `ANTHROPIC_AUTH_TOKEN` counts as unset. When `Anthropic::Client.new` receives no credential argument, it uses the first of these that it finds:

1. `ANTHROPIC_API_KEY`
2. `ANTHROPIC_AUTH_TOKEN`
3. `ANTHROPIC_PROFILE`
4. the workload identity federation variables
5. the active profile on disk

Staging therefore uses its token. The search happens only in that no-argument case. If the code passes one credential, the client uses it and does not fall back to the environment or a profile on disk.